With a pilot project finished, an IT manager at a small architecture firm wants to remove the connection that let Anthropic reach the firm's internal MCP servers. Terraform refuses to destroy it.

The refusal comes from `deletion_protection`, a boolean on the `anthropic_beta_tunnel` resource in the Anthropic Terraform provider. That resource manages an MCP tunnel. Destroying or replacing a tunnel archives it, and `deletion_protection`, which defaults to `true`, makes Terraform refuse both actions.

The order of steps matters. The manager sets the argument to `false`:

```terraform
resource "anthropic_beta_tunnel" "example_beta_tunnel" {
  display_name        = "Internal MCP servers"
  deletion_protection = false
}
```

He must apply that change first. Only afterwards can he destroy the tunnel, and the same sequence holds if he wants to replace it.